After hearing that a newer Claude model might cut costs, the maintainer of a meal-planning chatbot wants to edit one line, the model string, and deploy with the old prompts and the old effort value untouched.

A cost-motivated upgrade on the Claude API is still a migration, with three jobs attached. First, handle the new model's breaking changes; the `migrate` subcommand of the `claude-api` skill covers them. Second, re-run the prompt audit, the review of prompts, skills and tool descriptions that the `prompt-audit` subcommand performs. Third, re-sweep effort, which means testing several effort levels against an eval, starting from the new model's default.

Carrying over the old effort value skips that third job. Defaults and supported ranges vary by model, and in Anthropic's published runs the cheapest upgrade was often the new model at a lower effort setting.